`model`, `color` and `tools` are frontmatter fields of the Claude Code agent file in the plugin-dev AI-Assisted Agent Generation Template, set alongside `name` and `description`. The template uses `model: inherit`. The `color` is chosen from blue, cyan, green, yellow, magenta or red. The `tools` array is optional and restricts which tools the agent has:

```markdown
model: inherit
color: [choose: blue/cyan/green/yellow/magenta/red]
tools: ["Read", "Write", "Grep"]  # Optional: restrict tools
```